Long context pricing on Claude Haiku 5.5 applies to requests whose prompts run over 100,000 tokens, and each request is priced by its own prompt length. In Anthropic's October 7, 2026 run of 79 Claude Managed Agents tasks, 87 requests crossed that line. They were about 5% of all requests but 73% of the model's token cost. Viewed by task rather than by request, eight long-context tasks accounted for three quarters of the cost.